An intern named Oskar followed a notebook step meant to request numbered FAQ entries in his generated test data. He ran the cell, printed the notes that guide generation, and saw no change.

He is working through the Claude Cookbook recipe "Generate synthetic test data for your prompt template", which calls the Claude API from Python with `claude-sonnet-5-5`. The recipe stores Claude's plan for realistic test inputs in `planning_text` and edits it with a plain string replacement:

```python
planning_text = planning_text.replace(
    "each with a question and answer format",
    "each with a question and answer format and associated number.",
)
```

The recipe warns that the planning text might be slightly different on another run, so the replace may need rewriting. If the first phrase is not in Oskar's plan, nothing gets replaced. He runs `print(planning_text)`, finds the sentence that describes the document format, and copies its exact wording into the first argument.